After a truncation fix, the replayed sample of captured conversations still loses a thinking block to truncation on Claude Haiku 5.5. That single new drop is enough to hold back the final step of a Claude API preserved-thinking migration, because each repaired cause must produce none. When the replay does come back with zero new drops for all fixed causes, one change remains, shipped separately from the repairs and explicitly approved. It chooses how live traffic handles edited history, by setting `prefix_mismatch_behavior` for production.